**Shortcuts compared with what the grant-rfp-writer skill asks for**

Four shortcuts can tempt a small organization that is finishing a grant or RFP response. The grant-rfp-writer skill in Anthropic's Small Business plugin takes a position against each one.

| Shortcut | What the skill asks for |
|---|---|
| Estimating that a document fits its page and format limits | Limits are measured, not estimated |
| Assuming the deadline is in local time | The deadline is confirmed in the solicitation's time zone |
| Uploading on deadline day | The response is submitted early |
| Sending a program officer boilerplate | Correspondence sounds like the organization |

The first two rows come from the skill's pre-submission check, a list run before anything is sent. Measurement matters because, according to the skill, over-length responses get truncated or rejected. The time zone that counts is the one in the solicitation, meaning the funder's published request.

The third row concerns the submission portal. The skill calls deadline-day traffic on the portal a real and recurring reason that submissions are missed, and it notes that no appeal exists afterward.

The fourth row involves a different kind of cost. The skill holds that a nonprofit's relationship with a program officer, its staff contact at the funder, is a real asset. Correspondence that reads as boilerplate wastes that asset.